**Example Client ID Metadata Document for an MCP client**

A Client ID Metadata Document (CIMD) describes a Model Context Protocol (MCP) client to an authorization server, and it is hosted at the URL that the client uses as its ID. This one is for a native client with no secret:

```json
{
  "client_id": "https://app.example.com/oauth/client-metadata.json",
  "client_name": "Example MCP Client",
  "redirect_uris": ["http://127.0.0.1:8090/callback"],
  "application_type": "native",
  "grant_types": ["authorization_code", "refresh_token"],
  "response_types": ["code"],
  "token_endpoint_auth_method": "none"
}
```

It lists a loopback redirect URI, the authorization code and refresh token grants, and `none` as the token endpoint authentication method.